Every Monday, an analyst at a grocery chain pulls the same figures and writes the same recap before the team meeting. He would like to hand off the chore but isn't sure what else could go with it.

With Claude Tag in Slack, he can ask Claude to create loops, which handle cyclical tasks on a schedule or in response to unusual changes. Claude can help design them too: he can ask @Claude what repetitive jobs it has seen in his channels and how it can help.

Anthropic's data team listed four kinds it had implemented in its August 13, 2026 article: proactive readouts, test monitoring, observability, and triage. The first matches his case. Before a weekly standup, Claude summarizes what moved last week, how it compares to the week prior, and what is worth noting.